**Passing a complete argument object to an MCP tool from the Inspector CLI**

A script that already has a tool's arguments as one JSON object doesn't need to split them into `key=value` pairs. The MCP Inspector CLI can accept the object whole, which delivers `"10001"` in `{"zip":"10001"}` as a string. That holds only if the input schema declares `zip` a string or leaves it undeclared, because string values remain subject to schema conversion. The flag is `--tool-args-json`, and it can't be combined with `--tool-arg` in the same command.

```bash
mcp-inspector --cli node build/index.js --method tools/call --tool-name mytool \
  --tool-args-json '{"zip":"10001"}'
```